**My assumption has been one image per request, since Claude struggles with several at once, and that video is off the table. Still true?**

That view is out of date for Claude Opus 4.5 and Claude Opus 4.6. Both models have better vision than previous Claude models. They do better at image processing and at data extraction, and the gain is most noticeable precisely when several images sit in the context together, such as a set of photographed price lists that you want turned into one table.

Video is possible too, with one preparation step: break the video into frames first, then give those frames to Claude Opus 4.5 or Claude Opus 4.6 as images to analyze.